**Q: In a Claude Managed Agents multi-agent session, the sub-agents get the coordinator's tools and MCP servers automatically, yes?**

They don't. One coordinator delegates to a roster of agents, and each runs in its own context-isolated session thread. Threads share the sandbox, filesystem and vault credentials, but tools, MCP and context are not shared.

MCP servers are agent-scoped, while vault credentials are session-scoped and apply to all threads. The session therefore needs a credential for every MCP server used across its agents. Typical patterns for this setup are parallelization, specialization and escalation.